**Q: Our team has run the same program for years and we all know what we do. Honestly, what would we gain from having Claude diagram it?**

Yours is the situation an interactive theory-of-change diagram in Claude is meant for: you know what you do but have never drawn why it works. Filling in the boxes of a logic model, the stages from inputs to impact, is usually easy. Programs tend to fall apart at the arrows connecting those boxes, since each arrow rests on assumptions that rarely get written down. When Claude draws the chain in chat, each arrow can be clicked to reveal what that link assumes. Working through them one by one is often the first time a team sees those assumptions stated plainly.